You don't have to state the AWS region when registering an AWS KMS key with the Claude API, because an omitted region is taken from the key's ARN. In the Create External Key example, the ARN `arn:aws:kms:us-east-1:111122223333:key/abcd1234-5678-90ab-cdef-000011112222` is sent with no region, and `region: "us-east-1"` comes back. It is returned next to `kms_arn`, `type: "aws"` and `role_arn`, a deprecated field that is ignored and shouldn't be sent. All four are found inside the response's `provider_config` object.